**Did the refresh token reach the server? Two kinds of network failure**

Whether a customer's refresh token was sent decides how to treat a network failure in Claude Platform Linked billing, a Claude Platform OAuth beta feature. If the first request fails after connecting, the refresh might have worked, so Anthropic's Python sample calls it lost; this covers any `httpx2.TransportError` outside the two connection errors. If no connection to `auth.claude.com` was made, the token is unused. The sample then restores the original stored tokens, which clears the `on_hold` flag set before sending, and raises the error again. That second path handles `httpx2.ConnectError` and `httpx2.ConnectTimeout`.

```python
never_sent = (httpx2.ConnectError, httpx2.ConnectTimeout)  # clear the hold, re-raise
might_have_worked = httpx2.TransportError  # any other one: a lost refresh
```